**I thought read-only shell commands skip review in Claude Code's auto mode. So why did one just pause and then get blocked?**

That assumption no longer holds where the review runs on the server. Claude Code 2.1.281 (September 23, 2026) changed auto mode so that, where its classifier review runs server-side, read-only shell commands and sandboxed shell commands also wait for that review. If the classifier flags one, it is blocked. The pause you saw fits a command waiting for the review, and the block fits the review flagging it. The change was limited to setups in which the classifier runs server-side. Being read-only or running in the sandbox does not exempt a shell command there.